**`system.message` requests that are rejected during `requires_action`**

`system.message`, the event that appends system-level context in Claude Managed Agents (beta), is refused in two forms while a session sits idle with the `requires_action` stop reason:

- sent on its own
- sent with a `user.message`

The rejection lasts until the application resolves the pending tool events. A session with async tools, in which the agent's own scripts make the tool calls, departs from the second case: it can accept a `user.message` that has the `system.message` after it.